**Setting `cacheScope` to match intended visibility**

`cacheScope` in the Model Context Protocol (MCP) controls who may cache a response, taking the value `"public"` or `"private"`. The security guidance in the 2026-07-28 specification says server implementors should make sure this value correctly reflects the intended visibility of the primitive, such as a tool, prompt or resource. `"public"` suits lists of tools, prompts and resource templates that are identical for all users. `"private"` suits `resources/read` results that depend on the authenticated user, or filtered lists that vary per user.